Generic answers from an AI usually point to missing context: the AI has not been told about your research, your methods or your goals. The remedy is to supply that context and make it carry over from one session to the next. Claude Academy's AI Fluency for Scientists (beta) course teaches how to do this in its part titled "Give AI the context and goals it needs."